### Dropped remote MCP servers in `claude -p` and the Agent SDK

`claude -p` runs (Claude Code's non-interactive mode) and Agent SDK sessions handle a dropped remote Model Context Protocol (MCP) server by trying up to five reconnections. If all five attempts fail, Claude continues without that server's tools until the server reconnects. When the last attempt fails with a transient error, such as a timeout, Claude Code can keep retrying an HTTP or SSE server for up to about a day.